Who the token represents determines what it may do on the Workload Identity Federation management endpoints of Claude's Admin API. A CI job or other automation authenticates as a service account through a federated token, and some operations are out of its reach. A person at a terminal authenticates as a user instead, by signing in interactively, which requires the latest version of the `ant` CLI. Both routes produce an OAuth bearer token with the `org:admin` scope.